**Standard cost in `quote-build`**

In the `quote-build` skill of Claude for Manufacturing, standard cost and the item master come from the ERP, the plant's business system (NetSuite or Infor M3). Each cost is read from the field that the plant profile's cost map names, and a field equal to the sell price is never treated as a cost. Infor M3 gives no standard cost, so for that system the skill uses last purchase price first.